An organization webhook endpoint in the Claude API is an HTTPS destination for event deliveries that belongs to the organization itself. It is not owned by any one of the organization's workspaces. These endpoints are created with `POST /v1/organizations/webhooks`, a beta operation that needs the `anthropic-beta: webhooks-2026-10-07` header. Access depends on Anthropic turning the feature on for the organization, and organizations with HIPAA readiness enabled are excluded.